A sales operations lead has blocked out a day to rebuild her team's scheduled Claude reports, expecting them to break when the company merges chat and task work into one flow.

She can free up the day. After an Enterprise organization turns on Chat and Cowork unified, the new unified Claude experience, scheduled tasks and session history continue working. Nothing has to be updated or recreated.

One behavior deserves a check: scheduled tasks in the cloud may wait for approval, or finish without tools that are set to Needs approval. If a report stalls or comes back incomplete, that is a possible cause.

Turning off Cowork for a role or the organization is a separate change. It makes earlier tasks on members' computers read-only and stops scheduled tasks on those computers.